A sign maker plans to send her outreach by hand from her own inbox. She wants to see the totals at a glance and grab each message without retyping it.

The default output of the grow-pipeline skill in Anthropic's small-business plugin fits this use. It is a visual artifact: the run rendered as an HTML page in the house style. Stat tiles show prospects found, drafted and sent. The prospect list appears as rows, each with its reason for contact. A small label called an inferred-contact pill marks any row where the contact was inferred rather than verified.

Each drafted message is a copy block, so she can copy it and send it herself. This page is what she receives unless her stored `Output preference` asks for another form, such as docx, md, notion or canva.